**Q: Server supports MCP 2026-07-28, but Claude keeps sending `initialize`. Why?**

Check how your server handles `server/discover`. Claude calls that method to ask a remote Model Context Protocol (MCP) server which specification versions it supports. Two things must be true for Claude to choose the new version: the server answers within a second or two, and it lists `2026-07-28` in `supportedVersions`. A slow reply or a missing entry makes Claude use the older `initialize` handshake instead. This matters for elicitation (asking the person for input with a form or link), which you shouldn't rely on in Claude at 2025-11-25 and earlier. Some Claude connections also use `initialize` without asking first, so keep serving older versions from the same endpoint.